The regional endpoint type on Amazon Bedrock's `bedrock-runtime`, known as CRIS, keeps Claude requests on routes through specific geographic regions, and that routing is guaranteed. This guarantee makes it the required type whenever an application has data residency or compliance requirements. It has a price: for Claude 4.5 and later models, regional calls cost 10 percent more than calls to global endpoints, which route dynamically. That premium applies outside AWS GovCloud.